# Design note: preparing a repository for /ship and /steward watches

**Context.** Developers on this team use Claude Code's `/ship` and `/steward` commands. Both lead to a watch, in which Claude keeps working on a pull request from the developer's session. In auto mode Claude needs no approval to push commits to the branch, merge in the base branch (to resolve conflicts, for example), work on failing checks, and re-run failed ones on most hosts. It can also act on review findings that it judges to be problems, leave one comment summing up its review, answer comments, resolve threads, and re-request reviews on GitHub.

**Shared instructions.** We commit a file at `.claude/skills/steward/SKILL.md` in the repository's top folder. It says which checks matter and how the tests are run. Three limits shape how we use it:

- A line that installs or downloads something may be skipped by Claude.
- The file doesn't alter what Claude Code blocks during a watch.
- A developer who adds or edits the file while their watch is running ends that watch, so changes to it are made between watches.

**PR Steward.** The agent that an organization sets up, PR Steward, reads this same file. It is otherwise separate from the `/steward` command. A developer whose pull request has a PR Steward label takes over from PR Steward before starting a watch.

**Review bots.** Claude works on the developer's comments and, by default, on those of some reviewers. A trusted bot is added by name at the Claude Code prompt:

```text
/steward +my-lint-bot
```

**Trust.** Watches run only where the developer trusts everyone who can merge to the base branch or push to the branch, since those people can run programs on the developer's computer with the developer's credentials.